The `quote-build` skill in Anthropic's Claude for Manufacturing plugin tells Claude that having no intake form is not a reason to build nothing. A conversational request that states only a part and a quantity counts as a minimal intake. Everything else is recorded as null and placed on the missing register, the list of what has not been supplied. Claude then builds from the highest material price preference available, which is the third preference when only standard cost exists, and labels the buildup accordingly.